**Five calls in, five results out**

A turn from Claude holds five desktop actions, and the third one fails. Results one and two report success, and result three describes the error. Actions four and five are never executed, yet each is still answered by ID and marked as an error, like this:

```json
{
  "type": "tool_result",
  "tool_use_id": "toolu_01Kf7k2WpB4zQx6sC9dR3hTf",
  "toolset_name": "computer",
  "content": "Not executed: an earlier computer action in this turn failed.",
  "is_error": true
}
```

The sentence in `content` is the halt text for batch actions (multi-action turns) in the computer use toolset `computer_toolset_20260801` on Claude Platform.